When a `pkill` pattern would match the Claude Code process, the Bash tool's shell integration on Linux refuses it. The integration knows which process to protect because Claude Code passes its process ID to Bash tool commands, PowerShell tool commands, and hook commands in `CLAUDE_PID`. A script that intends to find or signal its parent Claude Code process can use the same variable on purpose. It is available in Claude Code v2.1.214 and later, and a PowerShell command reads it this way:

```powershell
echo $env:CLAUDE_PID
```